Two Compliance Access Keys with separate scopes are the recommended setup for any Claude Compliance API workflow that both reads and deletes data. One key holds the read scopes, such as `read:compliance_user_data`, and the other holds `delete:compliance_user_data`. With the permissions split this way, a leaked read key cannot delete chats, files, projects, or code artifacts from your Claude Enterprise organization.